`ERR_FILE_NOT_FOUND`, or "File not found", can follow `ant beta:sessions connect --web` when the browser can't access the system's temporary directory. The latest `ant` version opens the Claude Managed Agents session viewer through a redirect file kept there. The failed attempt doesn't count as opening the one-time URL. On the machine running the CLI:

1. Paste the printed URL into a browser within 2 minutes of its printing.
2. If that fails or time is up, press Ctrl+C, rerun with `--no-browser`, and paste the new URL.
3. If that fails too, press Ctrl+C and rerun without `--web` for the terminal view.